How long does a cached prompt prefix last on Claude Platform? If nothing else is chosen, it lasts five minutes, and that lifetime is refreshed without an added charge each time the cached content is used. A developer who wants an hour instead can have it by paying more for the cache write. These prompt caching options are named the 5-minute duration (default) and the 1-hour duration.